**`message_start` carries cache metrics when streaming**

`message_start` is the event in a streamed Claude API response where the prompt caching metrics arrive. Those metrics are `cache_creation_input_tokens` (tokens written to a new cache entry), `cache_read_input_tokens` (tokens retrieved from the cache for this request) and `input_tokens` (tokens after the last cache breakpoint). A request that is not streamed returns the same three fields within `usage` in the response. In the Python SDK, with a non-streamed result stored as `response`, this line prints them:

```python
print(response.usage.model_dump_json())
```